**Q: Our logs for failed Zoom calls only show the error message, so we can never tell which request broke. What should we be recording?**

Record the error together with the context of the call, as the common-errors reference in the partner-built Zoom plugin for Claude recommends. Its `logApiError(error, context)` example captures an ISO timestamp, the status, code and message, plus the endpoint, method and userId of the call. It prints the entry as JSON and leaves a commented-out line for sending it to a monitoring service.

```javascript
function logApiError(error, context) {
  const logEntry = {
    timestamp: new Date().toISOString(),
    status: error.status,
    code: error.code,
    message: error.message,
    context: {
      endpoint: context.endpoint,
      method: context.method,
      userId: context.userId
    }
  };
  
  console.error('API Error:', JSON.stringify(logEntry, null, 2));
  
  // Send to monitoring service
  // monitoring.track(logEntry);
}
```